A furniture maker has two accounting programs linked at once. When he asks how much customers owe him, he worries that the answer will add both programs together and come out inflated.

Anthropic's small-business plugin addresses this in `shared/connector-neutrality.md`. When two vendors in one category are connected, skills are told to "read both, total from one." Each connector supplies what it uniquely holds. A figure that must come from a single place, such as a cash balance, a revenue total or an AR (accounts receivable) figure, comes from the connector the owner names as the source of record for that run, and the output says which one that was. The rule adds, "Never sum the same figure across two connectors: that double-counts." If the furniture maker has QuickBooks and Xero connected and names Xero, his AR figure should come from Xero and be labelled so.